# Questions and answers: notifications and clicks in Claude Code

**How do I get a desktop notification while the terminal has focus?**
Set `CLAUDE_CODE_DISABLE_NOTIFICATION_PRESENCE_CHECK` to `1` on Claude Code v2.1.193 or later. The `PushNotification` tool's desktop notification then keeps arriving while you are focused on the terminal or typing in it.

**Does that also guarantee the mobile push?**
No. When Anthropic's servers detect that you are active, they can still suppress the `PushNotification` tool's mobile push.

**Can I stop my `Notification` hooks from running for unanswered permission requests in VS Code?**
Yes, from v2.1.233, by setting `CLAUDE_CODE_DISABLE_PERMISSION_PROMPT_NOTIFY_HOOKS` to `1`. It works in sessions where Claude Code sends permission requests to `canUseTool`, a callback of the Agent SDK. The VS Code extension and Claude Desktop both host Claude Code that way.

**Will the same variable quiet those hooks in my terminal?**
It won't, because it has no effect in terminal sessions.

**Clicking in fullscreen rendering expands tool output and opens links. Can I stop that and keep the wheel?**
`CLAUDE_CODE_DISABLE_MOUSE_CLICKS=1`, on v2.1.195 or later, disables click, drag and hover handling and leaves mouse-wheel scrolling working. Clicks also stop positioning the cursor.

**What if `CLAUDE_CODE_DISABLE_MOUSE` is set too?**
That variable, which disables mouse tracking in fullscreen rendering, takes precedence over `CLAUDE_CODE_DISABLE_MOUSE_CLICKS`.

**What does a settings file with these look like?**
Values under `env` take effect however `claude` was launched:

```json
{
  "env": {
    "CLAUDE_CODE_DISABLE_NOTIFICATION_PRESENCE_CHECK": "1",
    "CLAUDE_CODE_DISABLE_PERMISSION_PROMPT_NOTIFY_HOOKS": "1",
    "CLAUDE_CODE_DISABLE_MOUSE_CLICKS": "1"
  }
}
```